Assuming that only a major upgrade can break Python code that calls the Claude API is unsafe. Anthropic's `anthropic` package follows Semantic Versioning in general rather than strictly, and it reserves three kinds of incompatible change that can ship without a new major number. These concern static types alone, internals that were never meant for outside use, and changes expected to leave the vast majority of users unaffected. Any of them can arrive in a minor version of the Anthropic Python SDK.